# Worked example: a daily cost chart by model and cost type

A finance analyst on a Claude Enterprise plan maintains a chart fed by the legacy endpoint `GET /v1/organizations/analytics/cost_report`, using a key with the `read:analytics` scope. A new integration would use `GET /v1/organizations/analytics/cost`.

```bash
curl -G https://api.anthropic.com/v1/organizations/analytics/cost_report \
    -H "Authorization: Bearer $ANTHROPIC_API_KEY" \
    -d 'starting_at=2026-09-01T00:00:00Z' \
    -d 'ending_at=2026-09-15T00:00:00Z' \
    -d 'bucket_width=1d' \
    -d 'group_by[]=model' \
    -d 'group_by[]=cost_type'
```

**The time axis.** The range spans 14 days and `limit` defaults to 7 for `1d`, so the first page holds seven buckets, oldest first. Each runs from its inclusive `starting_at` to its exclusive `ending_at`, both in RFC 3339 format. A day without data is still present with empty `results`, so the axis has no gaps.

**The second page.** With `has_more` true, the analyst repeats the identical request and adds `page` set to the `next_page` cursor. On the last page `has_more` is false and `next_page` is null. An HTTP 410 would mean that the cursor expired after a data refresh, and the analyst would restart from page one.

**The series.** `cost_type` is `tokens`, `web_search` or `code_execution`. Had it been left out of `group_by[]`, it would be null and `amount` would combine all components. `model` holds names like `claude-opus-5-5`, which the `models[]` filter also accepts. It can be null for cost not attributed to a specific model, such as code execution or some flat fees, so the chart keeps a "no model" series.

**Unused columns.** `context_window` (`0-200k` or `200k-1M`), `inference_geo` (`global` or `us`) and `speed` (`fast` or `standard`) are null throughout, because the request did not group by them.